SlickTrip, a travel price-alert plugin in the Claude marketplace, has five watch tools: `check_my_watches`, `watch_list`, `watch_details`, `watch_change` and `watch_stop`. Its tool list also contains `explore_destinations`, `find_places` and `recent_deals`. SlickTrip users can ask what they are tracking, change an alert's price bar or channel, and stop an alert at any point.